# Decision guide: whose Entra application should Claude for Outlook use?

The Claude for Outlook add-in reaches mailboxes through Microsoft Graph, using either Anthropic's multi-tenant application or a single-tenant application that your organization registers in the Microsoft Entra admin center. Three questions settle the setup.

**Which cloud hosts your Microsoft 365 tenant?** Anthropic's application exists only in the global cloud. Tenants in GCC High, DoD, or 21Vianet must register their own and identify it with `graph_client_id`. A second setting, `graph_cloud`, names the cloud:

| Tenant | `graph_cloud` | Can it be omitted? |
| - | - | - |
| Commercial or GCC | `global` | Yes, it is the default |
| GCC High | `us-gov-high` | Yes |
| DoD | `us-gov-dod` | No |
| 21Vianet (China) | `china` | Yes |

GCC High and 21Vianet are detected at sign-in from the authority host that Outlook reports. An explicit value is still recommended when a compliance program requires endpoints fixed in the reviewed manifest instead of derived at runtime.

**Does policy allow consent to a third-party multi-tenant application?** If not, register your own. Approval and Conditional Access policy then sit entirely under your application, while the data flow and the token's location in the user's Outlook client stay the same. Your application needs the delegated Graph permissions `Mail.ReadWrite`, `Calendars.Read`, `User.Read`, and `offline_access`, plus "Grant admin consent". The admin consent link for Anthropic's application is then skipped, and users get no Microsoft permissions prompt.

**How are your manifests produced?** If you deploy through a third-party platform and generate manifests with the setup wizard, give the wizard the client ID as `graph_client_id`. Otherwise, add it by editing the manifest file.